# How to add error handling to a hand-written agentic loop (Anthropic Python SDK)

An agentic loop calls the Claude API, runs whatever tools Claude requests, returns the results and repeats. These steps make such a loop survive tool failures.

1. **Raise inside the dispatcher.** The function that maps a tool name to its implementation, here `run_tool(name, tool_input)`, can raise for any problem. A validation failure becomes `raise ValueError("Too many attendees (max 10)")`, and a name it does not recognize becomes `raise ValueError(f"Unknown tool: {name}")`.
2. **Guard each call separately.** Put `try`/`except Exception as exc` around every individual tool call, inside the iteration over `response.content`.
3. **Answer every request.** Build one `tool_result` per `tool_use` block, whether the call worked or failed, adding `"is_error": True` on failure.
4. **Extend the history and call again** with the same `tools`.

The code assumes that `client`, `tools` (the tool definitions), `messages` and a first `response` already exist.

```python
while response.stop_reason == "tool_use":
    tool_results = []
    for block in response.content:
        if block.type == "tool_use":
            try:
                result = run_tool(block.name, block.input)
                tool_results.append({
                    "type": "tool_result",
                    "tool_use_id": block.id,
                    "content": json.dumps(result),
                })
            except Exception as exc:
                tool_results.append({
                    "type": "tool_result",
                    "tool_use_id": block.id,
                    "content": str(exc),
                    "is_error": True,
                })

    messages.append({"role": "assistant", "content": response.content})
    messages.append({"role": "user", "content": tool_results})

    response = client.messages.create(
        model="claude-opus-5-6",
        max_tokens=1024,
        tools=tools,
        messages=messages,
    )
```

All results from one response travel together in a single user message, placed after the assistant message that requested them. Both kinds of `ValueError` from step 1 land in the `except` branch and reach Claude as error results.